**Case study: a proposal to moderate a billion posts with a Claude Opus model**

A platform team drafted a plan to send every post to Claude Opus 5 for moderation. One reviewer suggested Claude Opus 4.8 as a way to save money. Another asked the team to compare both with a smaller model first, since the size of the data is an important consideration when picking a model.

The team turned to Anthropic's published estimate, which models a social media platform of similar scale. It assumes 1 billion posts a month, 100 characters a post, one token for every 3.5 characters, 3% of posts flagged and 50 output tokens for each flagged post. The resulting volume is 28,600 MTok (million tokens) in and 1,500 MTok out.

| Model | Input rate | Output rate | Input cost | Output cost | Monthly (USD) |
|---|---|---|---|---|---|
| Claude Haiku 5.5 | $0.10/MTok | $0.50/MTok | $2,860 | $750 | $3,610 |
| Claude Opus 5 | $5.00/MTok | $25.00/MTok | $143,000 | $37,500 | $180,500 |
| Claude Opus 4.8 | $5.00/MTok | $25.00/MTok | $143,000 | $37,500 | $180,500 |

The first suggestion fell away, because the two Opus rows are identical. The second held: Claude Haiku 5.5 is a smaller, cost-effective model and an excellent choice when costs are a concern.

The team then looked at the output column. Anthropic's example prompts include an optional `explanation` field, in which Claude states why a message is unsafe. The binary prompt requests it only for a violation, and the risk-level prompt only for a level greater than 0. Dropping the field would cut output tokens further.

The revised plan carried a caveat. The estimate is based on Anthropic's batch processing prompt, and actual costs might differ.